# Glossary: terms for streaming Claude's thinking titles

**Thinking title.** A one-line status that names the task Claude is busy with at that moment. Titles are sent while the model reasons, so a user watching a streamed Messages API response sees progress through long reasoning instead of a blank area. The feature is in beta.

**`thinking.display`.** The request setting that controls what appears in each thinking block. The value `"titles"` asks for titles.

**`thinking-display-titles-2026-12-01`.** The beta header that enables titles. It goes on every request, not just the first. Together with streaming and `display` set to `"titles"`, it completes the three requirements for receiving titles.

**Thinking summary.** The display option for showing the reasoning itself. A title occupies the place where the summary would go in a thinking block, so one request returns summaries or titles and never both.

**Progress updates.** The option for an interface that should show only the notes Claude writes between tool calls.

**`thinking_delta`.** The delta type that carries a title. Each title has its own `content_block_delta` event in the server-sent event (SSE) stream, and its `thinking` string finishes with a newline:

```sse
event: content_block_delta
data: {"type":"content_block_delta","index":0,"delta":{"type":"thinking_delta","thinking":"Outlining the bulk copy and change capture step.\n"}}
```

**Empty delta.** A `thinking_delta` whose `thinking` value is `""`. The client ignores it.

**Latest title.** The most recent non-empty title received. This is the one an interface puts on screen.